**Which search finds what in a hybrid pipeline**

When a question has to be matched against passages that use the very same words, classic text search does the work, and in a hybrid RAG (retrieval-augmented generation) pipeline that side is called lexical search. When the goal is content that covers a related concept, embeddings and a vector database do the work, and that side is called semantic search. Claude Academy's "Building with the Claude API" course describes this division of labor for pipelines that use both methods together.